**Our older Claude Code install on Microsoft Foundry says "Please run /login". That should renew my Azure credentials, right?**

It won't. Before v2.1.273, Claude Code showed the generic `Please run /login` or `Failed to authenticate` message whenever Microsoft Foundry returned a 401 or 403, and that route can't refresh Azure credentials. The same thing happened for a 403 from Google Cloud's Agent Platform, where it can't refresh Google Cloud credentials either.

From v2.1.273, those cases read `Microsoft Foundry authentication failed` and `Google Cloud authentication failed`. For Foundry, refresh the credential you configured, for example with `az login`, and check access to the Foundry resource. For the Agent Platform 403, check IAM roles and model access.